Computer use is a beta capability on Claude Team and Enterprise plans, and whether it works depends on how a task is started. Tasks that a member starts with the "Cowork" option can't use it. It does work in the new Claude experience, which combines chat and Claude Cowork, after an organization owner turns computer use on. The rollout to organizations is gradual, so a given Team or Enterprise organization may not have it yet.